A marketing associate at a furniture maker has two Canva accounts, one for her job and one for her weekend craft projects. Her IT admin can picture her attaching the wrong one to Claude at work by mistake, and he wants to rule that out for the whole staff.

Claude's enterprise-managed authorization, announced by Anthropic on June 18, 2026, gives him a way. Admins can require that an MCP connector, a Model Context Protocol link between Claude and an outside tool, only ever connects through the identity provider (IdP), the system that governs company access. Anthropic says this keeps work and personal use cleanly separated and prevents someone from accidentally linking a personal account to a work tool. Canva was among the MCP providers supporting the feature at launch.